Extended batch output isn't available on Claude Sonnet 5.6. A batch request whose `max_tokens` value exceeds the standard limit gets an error from the Claude API, even when it carries the beta header that lifts the limit on Claude Sonnet 5.5. When moving such batches to Claude Sonnet 5.6, lower `max_tokens` to fit the standard limit. The header to look for in existing code is:

```text
output-300k-2026-03-24
```